**Where do I set up custom roles, and do I have to be an Owner?**

*I run IT for our company's Claude account. Someone mentioned custom roles, but I assumed only the Primary Owner could touch them.*

More people than the Primary Owner can manage them. Custom roles are available to Claude organizations on an Enterprise plan, and they are managed under Organization settings > Roles. Three kinds of members can do this: Owners, Primary Owners, and anyone whose custom role has the Identity & Access permission set to "Can manage." If you aren't an Owner, that permission on a custom role is your route to the Roles page.